Before recommending an upgrade, a data science lead wants to see a number from a company that compared a new model with the one it was already running on real work. Balyasny Asset Management reported such a comparison. According to Chief AI Officer Charlie Flanagan, in an interview Anthropic published on September 17, 2026, Claude Fable 5 achieved 89.4% versus 86.1% for the firm's prior production model on the relevant subset, across thousands of tasks. The figures come from Balyasny's own evaluation, which uses real-world financial tasks with verifiable outcomes rather than general benchmarks, so she should present them as the firm's result on its own tasks. Flanagan said Claude Fable 5 stood out most in complex planning, analysis and agentic execution.